**Got `doc_embds` (corpus vectors) and `query_embd` (one query vector) from `voyage-4`. Shortest NumPy for the top hit?**

Two lines of Python do the scoring and the picking, assuming `documents` is the list of texts you embedded with Voyage AI:

```python
import numpy as np

similarities = np.dot(doc_embds, query_embd)
retrieved_id = np.argmax(similarities)
print(documents[retrieved_id])
```

The `np.dot` call produces one score per document in a single step, and `np.argmax` returns the position of the highest score, which is the index of the best match. A plain dot product is enough because Voyage AI normalizes its embedding vectors to length 1. For vectors of that length, the dot product and cosine similarity are the same number, so no extra normalization is needed before ranking.